# Worked example: a join form that accepts a pasted Zoom invite link

A web app embeds Zoom meetings and has two form fields, `meeting_number` and `password`. Users want to paste a whole invite link. The Zoom Meeting SDK Web skill (`zoom-meeting-sdk-web`), part of the partner-built Zoom plugin in Anthropic's knowledge-work-plugins repository, offers this helper:

```javascript
// Users can paste full Zoom invite links
document.getElementById('meeting_number').addEventListener('input', (e) => {
  // Extract meeting number (9-11 digits)
  let meetingNumber = e.target.value.replace(/([^0-9])+/i, '');
  if (meetingNumber.match(/([0-9]{9,11})/)) {
    meetingNumber = meetingNumber.match(/([0-9]{9,11})/)[1];
  }
  
  // Auto-extract password from invite link
  const pwdMatch = e.target.value.match(/pwd=([\d,\w]+)/);
  if (pwdMatch) {
    document.getElementById('password').value = pwdMatch[1];
  }
});
```

Suppose the pasted link carries the number `12345678901` and ends in `pwd=abc123`. The `input` event fires, and `replace` removes non-digit characters. Its pattern has no `g` flag, so only the first such run goes. The pattern `/([0-9]{9,11})/` then finds a run of 9 to 11 digits, the length of a meeting number, and `meetingNumber` becomes `12345678901`. Next, `/pwd=([\d,\w]+)/` runs against the original text, captures `abc123` and writes it into the password field. A link with no `pwd=` leaves that field unchanged.

Before the SDK is initialized, the page can also test browser compatibility:

```javascript
const requirements = ZoomMtg.checkSystemRequirements();

if (!requirements.browserInfo.isChrome && !requirements.browserInfo.isFirefox) {
  alert('For best experience, use Chrome or Firefox');
}
```

In the skill's example the alert appears only when the browser is neither Chrome nor Firefox, and it is advice rather than a block.